To clear the holiday rush faster, a food bank's developer lets one server handle two donation-sorting jobs in parallel. Both draw on the same shared notes about pantry stock. The first job proceeds, and the second never starts.

The server is a self-hosted worker host for Claude Managed Agents (beta), and the shared notes are a memory store mounted as a directory under `/mnt/memory/`. Two sessions on one filesystem that use the same store path conflict, and the worker logs `something already exists at the memory store's path`.

Deleting the directory is the wrong move while the first session is running; its worker removes the directory when it finishes with that session. To run both sessions at once, the developer has to isolate the sessions that share the store. The same log line can also mean a killed worker left a directory behind, so check which case applies.